# Briefing: which policy topics the policy-lookup skill lists

**Subject.** The policy-lookup skill ships in the human-resources plugin, which Anthropic publishes in the GitHub repository anthropics/knowledge-work-plugins. Its job is to look up company policies and explain them in plain language. It responds to employees' questions on policies, benefits and procedures, working either from connected knowledge bases that it searches or from handbook content the user provides.

**Coverage.** The skill names seven areas of common policy topics, each with its own subtopics.

| Area | Subtopics |
|---|---|
| PTO and Leave | Vacation, sick leave, parental leave, bereavement, sabbatical |
| Benefits | Health insurance, dental, vision, 401k, HSA/FSA, wellness |
| Compensation | Pay schedule, bonus timing, equity vesting, expense reimbursement |
| Remote Work | WFH policy, remote locations, equipment stipend, coworking |
| Travel | Booking policy, per diem, expense reporting, approval process |
| Conduct | Code of conduct, harassment policy, conflicts of interest |
| Growth | Professional development budget, conference policy, tuition reimbursement |

PTO stands for paid time off and WFH for work from home.

**Placements worth noting.** Expenses show up in two areas: expense reimbursement is listed under Compensation, while expense reporting is listed under Travel, next to per diem and the approval process. Tuition reimbursement is not grouped with Compensation; it appears in Growth, alongside conference policy and the professional development budget. The equipment stipend is a Remote Work item, wellness counts as a Benefits item, and sabbatical is filed with the other kinds of leave. Equity vesting and bonus timing are both Compensation topics, and conflicts of interest come under Conduct.